Kwame, a sales rep, had half written a message in Claude for iOS when his company announced that phone access to work accounts would be blocked that afternoon. He wondered whether his conversations would vanish.

Under the Mobile app restriction setting (Team and Enterprise plans), nothing is deleted from a user's account. What can change is the phone. Newer Claude Mobile app versions may hide the organization and later remove its saved copy from the device, including unsent drafts, so Kwame's unfinished message is the thing at risk, and he should send it or copy it before the block starts.

Admins shouldn't assume that every phone gets cleared. Older app versions are blocked too, but they may show a generic error and they don't remove saved data. A phone that's offline keeps its copy.